**`status.last_checked_at` on our External Storage bucket hasn't advanced in days. What does that mean?**

A frozen timestamp indicates that Anthropic's daily check of your customer-owned storage bucket isn't reaching a result. During that time `status.healthy` keeps its earlier value, so it describes an old check. The organization webhook events (beta, Claude API) `external_storage.failed` and `external_storage.recovered` might both be missing until some check produces a result again.

Start with IAM. Removing or modifying a role can cause this, so review the roles through which Anthropic gets access to the bucket. Because no event may flag the condition, watch `status.last_checked_at` yourself through the Admin API.